**Visibility of work in a Claude Tag public channel**

A public channel shows Claude's work to everyone in it. Because of that, Claude Tag requests should be placed according to who may see them. Restricted information belongs in a private channel. Work that only you should see belongs in a direct message (DM) with Claude.